Developers who want to pass their own tools to the TypeScript `SessionToolRunner` for Claude Managed Agents have a reference example in Anthropic's claude-quickstarts repository. That example starts from a webhook and needs no container: the runner executes in a Durable Object, works over a filesystem held in memory, and has only a stub for `bash`. Among the self-hosted sandbox demos, it is the one called `cloudflare-worker/`.